**Q: Do I have to save a duplicate of my lead agent so it can split a big job with clones of itself? Using Claude Managed Agents from Python.**

No duplicate is needed. Put `{"type": "self"}` in `subagents.predefined_agents`, the roster of agents that the coordinator (your lead) can delegate to, and it can spawn copies of itself. The entry mixes freely with string IDs and `{"type": "agent", ...}` references:

```python
multiagent={
    "type": "multiagent_20261001",
    "subagents": {
        "type": "enabled",
        "predefined_agents": [
            {"type": "self"},
            reviewer.id,
            {"type": "agent", "id": test_writer.id, "version": 4},
        ],
    },
    "workflows": {"type": "enabled"},
}
```

A roster holds at most one `self` entry, and the coordinator can spawn it many times. The feature is in beta, and Amazon Bedrock takes only the older `coordinator` type.